A game developer keeps an automatic list of the files Claude Code changes so he can skim them later. He notices that a config file Claude rewrote with a shell one-liner never showed up.

His list comes from a Claude Code hook (an automatic shell command) whose matcher, or filter, is `Edit|Write`. That only catches those two tools, and Claude can also create or modify files by running shell commands. A hook that must see every file change has two options:

- Add a `Stop` hook that scans the working tree once per turn.
- For per-call coverage, also match `Bash|PowerShell` and have the script list modified and untracked files with `git status --porcelain`. Matching `Bash` alone is not enough.

```json
{
  "hooks": {
    "PostToolUse": [
      {
        "matcher": "Edit|Write|Bash|PowerShell",
        "hooks": [
          { "type": "command", "command": "git status --porcelain >> ~/changed-files.txt" }
        ]
      }
    ]
  }
}
```